**The eval audit checklist in the Claude API skill**

The Claude API skill includes an audit checklist for evals of Claude-powered applications. It is run against two freshly built pieces: the runner, which sends each input through the app, and the grader, which scores each output. The audit belongs before the first paid full run. It takes only minutes, and it catches most wiring bugs before they cost a complete pass over the input set.